**Data Retention and Model Training for Anthropic's Commercial Customers**

Anthropic publishes its privacy explanations in the Anthropic Privacy Center at privacy.claude.com. One of its collections, titled "Commercial Customers", contains 30 articles and is written for organizations that use the API, the Console, or the Team and Enterprise plans. Several of those articles deal with two connected subjects: how long data is kept, and whether it is used to train models.

Four articles address retention, each from a different angle. "How long do you store my organization's data?" covers the storage period for an organization's data. "Data retention practices for Covered Models" deals with retention for the models that Anthropic calls Covered Models. A third article, "Configure custom data retention controls for Enterprise plans", documents retention settings that can be configured on Claude Enterprise plans. The fourth is written for customers who hold a zero data retention agreement with Anthropic, and it answers which products such an agreement applies to. Its title is "I have a zero data retention agreement with Anthropic. What products does it apply to?"

These four topics are distinct. A zero data retention agreement is an agreement between a commercial customer and Anthropic, while custom data retention controls are something configured on an Enterprise plan.

Training is covered by two articles. "Is my data used for model training?" takes up the customer's own data, and "How do you use personal data in model training?" takes up personal data. A reader on a Team plan, an Enterprise plan, the Console or the API finds both in the Commercial Customers collection.